The delivery limit for Claude Managed Agents webhooks is three attempts per endpoint per event. Anthropic POSTs the event to the subscribed HTTPS endpoint and retries on failure until that limit is reached, except that a response which auto-disables the endpoint is never retried. When the final attempt fails, the event is dropped. It is not queued for later, and nothing signals that it was lost. Webhooks therefore notify an application of state changes without acting as a durable log of them.